To stop restating design requirements with every request for a dashboard or presentation, a Claude user can install a Skill whose files Claude consults automatically whenever visual output is requested. In the Claude Academy example, installation means adding one folder, complete with its instruction file and all of its reference files, to the skills directory. That folder is called design-elevation. Code execution and file creation has to be enabled for Claude to use it.